A wedding planning agent has several vendor checks in flight. The one for florists finishes, and the backend's closing message for that call contains only `tool_reference` blocks. The Claude Messages API returns the 400 error ``a `tool_result` that holds a `tool_reference` block``.

With async tools, that closing message is a late result: it follows the call's earlier result. Late results can't carry these blocks. The simple fix is to remove them and, since no `content` remains, add brief text on how the call ended, such as "Florist check finished."

Claude doesn't receive removed blocks, however. If it might need them, whether from a late result or a progress update, convert only this call into an ordinary call: replace its first result with one final result holding just the blocks, and remove its late results from `messages`. The other vendor checks can remain async, and the wait tool stays in `tools`.